Closed terms for Enterprise Frontier Safeguards (EFS, in beta) don't remove every benefit of Anthropic's approval. A company that sends Claude requests through a vendor can still obtain the data retention exemption, which needs no terms accepted and starts once the vendor moves the requests. The condition is that legacy zero data retention (Legacy ZDR) applies. The Verification Portal signals this situation by showing **You're approved** together with **Set up organizations**.